`anthropic.Anthropic()` creates the client in Anthropic's Python SDK example for legal summarization. The client then sends one user message holding the prompt, along with a system prompt that sets a legal analyst role. The example's defaults are Claude Opus 5.6 (`claude-opus-5-6`) and 16000 max tokens. Here, `prompt` is the string containing the instructions and the sublease text.

```python
client = anthropic.Anthropic()

response = client.messages.create(
    model="claude-opus-5-6",
    max_tokens=16000,
    system="You are a legal analyst specializing in real estate law, known for highly accurate and detailed summaries of sublease agreements.",
    messages=[{"role": "user", "content": prompt}],
)

summary = next(block.text for block in response.content if block.type == "text")
```

The last line returns the text of the first block whose type is `"text"`.